**The `next` schema: a test fixture for Claude API structured outputs**

The `next` schema is a raw JSON schema whose only use is provoking `stop_reason: "schema_enforcement_failed"`, the signal that a response missed its schema. Every object in it requires a `next` property pointing back to the root:

```json
{"type": "object", "properties": {"next": {"$ref": "#"}}, "required": ["next"], "additionalProperties": false}
```

Pair it with a short prompt, pick a model that returns this stop reason (it exists on models later than Claude 5.5), and set `max_tokens` to 1,024 or more so the token limit doesn't end the request first. Recursive schemas aren't supported. The API accepts this one, but it belongs in this test alone.